**Q: I added `--bare` to my `claude -p` script. I'm signed in with my claude.ai account, so authentication should carry over, right?**

It doesn't. Claude Code's bare mode doesn't use your claude.ai login, so the run needs credentials another way. You have three options: set the `ANTHROPIC_API_KEY` environment variable, pass an `apiKeyHelper` in the file you give to `--settings`, or use your cloud provider's credentials.

Know what else the flag leaves behind. `--bare` skips your hooks, skills, MCP servers, and `CLAUDE.md` files, from both the repo and your home directory. A scripted run with `--bare` won't have the project instructions or MCP servers that your interactive sessions load from those places.